`anthropic.BetaSessionNewParamsAgentUnion{OfString: anthropic.String(agent.ID)}` is the short way to tell a Claude Managed Agents session which agent to use in the Anthropic Go SDK. It carries the agent's ID and nothing else, which is sufficient whenever the session does not depend on a particular agent version.

```go
Agent: anthropic.BetaSessionNewParamsAgentUnion{OfString: anthropic.String(agent.ID)},
```

For a session that has to use one specific version, the same union offers the typed `OfBetaManagedAgentsAgent` variant, which Go SDK 2.16.0 and earlier spell `OfBetaManagedAgentsAgents`.